**A script that tried to reach the internet**

Elena, a security engineer at a logistics firm, is reviewing an agent that runs model-written scripts against Model Context Protocol (MCP) servers. She notices that the developers left outbound connections open so the scripts could contact those servers themselves.

The agent uses MCP programmatic tool calling, in which the model writes code that calls tools and a sandbox executes it. In this design the sandbox should have no direct network access. All external communication flows through the host broker, the part of the host application that receives function calls from the sandbox and forwards them to MCP servers. The broker is what enforces authorization and access control.

Elena can ask the team to deny network permissions fully. The scripts keep working because the host injects function stubs, intercepts calls to them over an in-process or stdio channel, and sends them on as `tools/call` requests.